A tutor app that explains algebra mistakes to teenagers has just gained a new backend developer. Her first ticket reads only "make the explanations show up sooner." The app calls the Claude API, and so far her research consists of forum threads and a half-remembered conference talk. Before she touches any code, she wants one dependable starting point written for this API.

Anthropic publishes a cookbook on exactly this subject. Its title is "Latency optimization on the Claude API", where latency means the time a user waits for a result. It lives at:

https://platform.claude.com/cookbook/latency-optimization-latency-optimization

Any idea she takes from it still has to be tested on the tutor app, because every workload differs. A change counts as a win only once a measurement shows the wait fell and the project's eval, its set of quality tests, shows the explanations held up.